**Getting an analysis of a team's Claude usage**

An admin on a Claude Enterprise plan who wants to know what a team does with Claude defines the scope first: a report name, the team or department, the dates, and the products. A preview shows the number of sessions to be sampled. Documents added through "Add files" help Claude tailor the result. The admin then picks recipients, a template, the questions Claude will answer, and any custom insights, and finishes with "Create report." This flow is how a smart report is made; it begins at "New report" under Analytics > Smart reports, at claude.ai/analytics/insights, after the organization enables the feature.